**Is there a way to run a self-hosted Managed Agents worker without writing code? I just want to try it out.**

The `ant` CLI ships a worker. Export the environment key, which you generate in the Console on the environment's page, and start polling:

```sh
export ANTHROPIC_ENVIRONMENT_KEY=sk-ant-oat01-...
ant beta:worker poll --environment-id env_... --workdir /workspace
```

The `env_...` ID is that of an environment created with `config: {type: "self_hosted"}`. This beta worker command serves the built-in tools `bash`, `read`, `write`, `edit`, `glob` and `grep`. That toolset is fixed, so when you need custom tools you have to move to the SDK worker path, where `EnvironmentWorker` and the lower-level helpers live.